Turning live Zoom audio into text outside Zoom means passing chunks to a transcriber and collecting the results. In the Zoom plugin's AI Integration guide from anthropics/knowledge-work-plugins, audio from RTMS, the real-time media route, goes out and text comes back like this:

```javascript
rtmsClient.on('audio', (audioChunk) => {
  transcriber.send(audioChunk);
});

transcriber.on('transcriptReceived', (data) => {
  const transcript = data.channel.alternatives[0].transcript;
  processTranscript(transcript);
});
```

The text sits at `data.channel.alternatives[0].transcript`. The `transcriber` object is a live Deepgram transcriber, created with `deepgram.transcription.live({ punctuate: true, interim_results: true, language: 'en-US' })`.